Handled manually, a `pause_turn` stop on a Claude API message thread (beta) needs a continue request with `"messages": []`, plus a full replay if that request returns a 404 error. The SDK thread helper folds both steps into one call made with no messages. Ruby code calls `send_message()`, Go and C# code call `Send()`, and the name in Python is `send()`, as in `thread.send()`. Don't pass a new `user` message at this point, since the API rejects one while the turn is paused.